# Incident walkthrough: a transcript download that stalled over a weekend

Consider a job that reads one long transcript from the Claude Compliance API endpoint `GET /v1/compliance/apps/sessions/local/{session_id}/messages`. Local sessions are those that run on users' machines. The job starts on Friday afternoon, its host goes down, and an engineer picks it up on Monday. Three 400 responses follow.

**First attempt.** The engineer resumes with the saved `page` cursor and gets:

```text
The page cursor has expired. Restart the walk without a page parameter; results will reflect the current retention boundary.
```

A walk is one pass through the pages, and this endpoint's cursors expire 24 hours after the walk began. The remedy is to drop `page` and start over. Monday's walk uses the retention boundary in effect on Monday, so messages that aged out of the retention period during the outage do not come back.

**Second attempt.** A few pages into the new walk, the engineer changes `order` but keeps the latest cursor. The reply is `The page parameter is not a valid cursor for this request.` Each cursor here belongs to the session and the `order` it was issued for, so it works only with those original values.

**Third attempt.** Hoping to switch truncation off, the engineer sets `tool_result_max_bytes=0` and receives an `invalid_request_error`. That parameter and `tool_use_input_max_bytes` take either a positive byte count or `-1`, which selects the server maximum. The remote endpoint, `GET /v1/compliance/apps/sessions/remote/{session_id}/messages`, applies the same rule.

The request that starts the successful walk:

```text
GET /v1/compliance/apps/sessions/local/{session_id}/messages?tool_result_max_bytes=-1
```